**Form validation in an Agent Skill: ship my own script, or describe the rules and let Claude code it up?**

Ship the script. Form validation is a deterministic operation, and for those the recommendation is to write something like `validate_form.py`, bundle it with the Skill, and not ask Claude to generate the validation code.

Pre-made utility scripts are more reliable than generated code and keep behavior consistent from one use to the next. They save time, since no code has to be generated, and they save tokens, since Claude can run the script through bash and only its output enters the context. In the Skill's instructions, state clearly that Claude should run `validate_form.py`.